Which licenses a team accepts, sends to review or bans is decided by its own uploaded OSS policy, if its practice profile points to one; that policy is the source of truth for the license check. The profile lives at `~/.claude/plugins/config/claude-for-legal/ip-legal/CLAUDE.md` and is loaded before anything else. A profile still holding placeholders halts the review until the user runs `/ip-legal:cold-start-interview`. These are the opening instructions that the `oss-review` skill in Anthropic's claude-for-legal `ip-legal` plugin gives Claude.